**A plugin shows up as an error despite automatic updates**

Kofi, a QA engineer, relies on Claude Code to keep his plugins current in the background. One morning he finds his test-report plugin listed on the Errors tab in `/plugin`, though he changed nothing.

That plugin's marketplace entry sets `headersHelper`, a command that produces HTTP headers for downloading the plugin's archive. During background auto-update, Claude Code doesn't run an entry's command or download its archive. The same is true at session start for a plugin whose archive was never downloaded. In both cases Claude Code lists the plugin in the `/plugin` Errors tab, so the user knows to install or update it themselves.

Kofi can update the plugin from its own view in `/plugin`, or run `claude plugin update` for it in his shell, and accept the command when it is shown.